A museum audio-guide chatbot began answering in the wrong tone after a deploy. The developer needs to confirm which instructions were actually sent, next to the visitor's question and the reply, without adding print statements.

Claude API OpenTelemetry tracing records all three when the content mode is Full content. The place to look is the `anthropic.messages.create` server span, the trace step that the API emits for a Messages API request. Its attributes divide the exchange this way:

| Attribute | Holds |
|---|---|
| `gen_ai.system_instructions` | the system prompt |
| `gen_ai.input.messages` | the request's messages |
| `gen_ai.output.messages` | the response |

Under the default Metadata only mode, spans don't include prompts or responses. If the system prompt is absent under Full content, she should check `anthropic.content.truncated`, because an oversized request span drops the system prompt and earliest messages first.